Oluwaseun, a cloud engineer, encrypts a workspace's stored data with a key that his team keeps in its own cloud key management service (KMS). The key is due for rotation, and he wonders whether to swap in a new key ID in Terraform.

He should not. On `anthropic_beta_workspace` in the Anthropic Terraform provider (public beta), `external_key_id` is the ID of a customer-managed encryption key (CMEK) configuration. Such configurations are created with the External Keys API, and setting the field requires CMEK to be enabled for the organization. Once it is set, data stored for the workspace is encrypted with the referenced key.

The field is write-once: a key attached to a workspace cannot be detached or replaced. To rotate key material, Oluwaseun rotates the underlying key on his cloud KMS, and `external_key_id` in his configuration stays the same.